**Briefing: the Goodnotes listing in the Claude marketplace**

Goodnotes appears in the Claude marketplace under the tagline "Turn AI insights into documents". The listing's central claim is that Goodnotes instantly converts AI conversations into editable Goodnotes files. The output it describes is therefore a file that can still be changed after it is made, and the listing offers an "Add to Claude" link.

Three tools come with the listing:

- `draw_svg_image`
- `generate_mermaid_diagram`
- `create_markdown_text_document`

The last of these names refers to markdown, a plain-text way of marking up headings, lists and similar structure. According to the listing, Goodnotes renders markdown content as rich text documents, which it calls "beautifully formatted". The other two names refer to SVG, code that describes vector graphics, and to Mermaid, a text syntax for describing diagrams.

The listing also describes what happens once a file exists. Whether the material is text, a flowchart or an image, it says, users can move their ideas from the chat to the page. The next steps take place in the Goodnotes app, where the listing names three activities: refining the material, annotating it and sharing it. The workflow that Goodnotes presents thus has two locations, with the idea starting in the AI conversation and the follow-up work done in the app.